The default workspace of your Claude Console organization is the only workspace from which the Console sends a Sign in with Claude app (beta) for review. When that workspace is in the EU, the Console can't send the review at all. The limit covers a first submission of the app as well as a later change to it. Contact Anthropic support at https://support.claude.com/en/articles/9015913-how-to-get-support to proceed.